Another AWS account, a separate organization inside it, and an active private offer belonging to that organization: some Claude Platform on AWS customers need all three before they can switch on HIPAA readiness in the Claude Console. The extra setup exists because the Console route is open only to organizations without a particular data arrangement. Customers affected are those whose existing organization operates under Zero Data Retention (ZDR).